**Checklist for a programmatic tool result request**

A programmatic tool result request delivers a tool's output to code that Claude is running and has paused. It belongs to programmatic tool calling on the Claude API, which needs code execution tool version `code_execution_20260120` or later. Check three things before sending it:

1. The user message carrying the output holds `tool_result` blocks and no other block type.
2. The `container` ID from the paused response is included, since the API rejects the request without it.
3. The `tools` array matches the one in the original request, so the code execution tool is still present.

The full conversation history goes along as well.